**Q: Added a list of backup models to my `/v1/messages` call, got a 400. Why?**

One documented cause is the model you requested. In the Claude API's beta Messages API, `fallbacks` is the opt-in server-side retry on substitute models when the requested model declines for policy reasons, and some models don't support it. On those models, passing a list of fallback models in `fallbacks` returns a 400 error.

The string form behaves differently. Sending `"fallbacks": "default"` to a model without fallback support runs the request on that model alone, so a declined request stays declined. Also check each entry's keys: only `model`, `max_tokens`, `thinking`, `output_config` and `speed` are accepted, and any other key is rejected at parse time.